Rafael's cleanup script prints "done" as soon as any reply comes back from a request to remove a Claude project file. He would prefer to check something in the reply body that actually says the file was removed.

His script uses the Delete project document endpoint of the Claude API's Compliance API, `DELETE /v1/compliance/apps/projects/documents/{document_id}`, which hard-deletes a project document permanently. The response includes a `type` field, a constant string that confirms the deletion. Its value is `"claude_project_document_deleted"`:

```json
{
  "id": "id",
  "claude_project_document_id": "claude_project_document_id",
  "type": "claude_project_document_deleted"
}
```

Since the value is constant, an exact string comparison is all the check requires. Rafael changes the script to parse the JSON and print "done" only when `type` equals `"claude_project_document_deleted"`.